Vercel, according to its Claude Marketplace listing, is built for everyone, "from a person with an idea to a professional developer." The listing divides the work in two. The user does the building with Claude, and Vercel takes on the rest, which the listing names as deployment, security, governance, and global delivery.